**I've been looking at the Delulus Director plugin in the Claude marketplace and noticed something called course-routing. My guess is that it's what I'd lean on for my Beat Map, my Midjourney prompts and that kind of course work. Have I got that right?**

You have. The `course-routing` component of the Delulus Director plugin is intended for Delulus Productions course work, used with the Delulus Director connector, which is the plugin's other included part and connects to director.delulus.productions. The Beat Map and Midjourney prompts both appear among its listed uses. According to the plugin's marketplace listing, those uses include developing ideas, story and the Beat Map, the Script Draft, characters and Midjourney prompts, acting, and editing. The plugin itself is aimed at students of the Delulus Productions filmmaking course.